Async tools on the Claude Messages API aren't available to an organization that has HIPAA readiness enabled. For such an organization, a request returns a 400 error if it contains the wait tool (`wait_20261101`), a running result, or a late result. A running result is a `tool_result` block with `status: "running"`. A late result is any result for a call beyond the first one, which sits in the `user` message right after the call.